**Q: A tool name in my role's permissions came back as a short readable bit followed by a long hex string. I'm guessing there's no way to turn that back into the tool's real name?**

Your guess is right. In the `anthropic_rbac_role_permissions` data source of the Anthropic Terraform provider (public beta), `connector_tool.tool_name` is the published name of the connector tool. When that name contains characters outside `[a-zA-Z0-9_-]`, or collides with a reserved form, it is server-encoded into the form `{prefix}_{32-hex}`. The prefix is a shortened, readable piece of the name, and the rest is a hash. The encoded form is stable, but the published name is not recoverable from it.